**Decision guide: how employees get Claude for Intune onto an iPhone or iPad**

Claude for Intune is the managed version of Claude for iOS for Enterprise plan organizations that use Microsoft Intune. The standard Claude app is a different App Store listing, so tell employees the right name: Claude for Intune appears in the App Store as "Claude Intune". The installation route depends on how each device (iOS or iPadOS 18.0 or later) is managed.

**Is the device personal and not enrolled in Intune (app protection only)?** You don't need to add or assign the app in Intune. Employees install it from the App Store and sign in with "Continue with Microsoft", and your app-protection policy applies after they sign in. Listing the app in Company Portal is optional: add it as an iOS store app and assign the user group as "Available with or without enrollment".

**Is the device enrolled with Apple User Enrollment?** Send employees to the App Store to install it themselves. Intune can't install an app added as an "iOS store app" on these devices, and Company Portal shows "This device needs to be managed before you can install apps."

**Is the device company-owned and enrolled in Intune?** Add Claude for Intune as an iOS store app and assign it to user groups or device groups. Choose Required to install it automatically, or Available for enrolled devices to let employees install it from Company Portal.

One condition holds on all three routes. Create an Intune app-protection policy that includes Claude for Intune, and assign it to everyone who will use the app, before anyone signs in. Employees who sign in with no policy applying to them are signed out right away.